**Migration checklist: adding programmatic tool calling to an agent that already uses async tools**

Programmatic tool calling lets code that Claude runs in code execution call your custom tools. Async tools on the Claude Messages API let your application answer a slow call with a `tool_result` of `status: "running"` and send the outcome later, with no beta header of their own. Both can be in one request, within limits. Work through these steps before you enable the combination.

1. **List what can stay async.** Only a direct call to a custom tool qualifies. A call from Claude's code never does, and neither does a server tool call or an MCP connector call.

2. **Protect the slow tools.** For every tool that you want to keep answering with a running result, leave `allowed_callers` out of its definition or restrict it:

   ```json
   "allowed_callers": ["direct"]
   ```

   Claude then calls that tool itself, outside its code, and the call can be async.

3. **Branch on the caller.** Before your dispatcher marks a call as running, have it read the `caller` field of the `tool_use` block. If the field names code execution, the call came from Claude's code and needs a final result.

4. **Put a deadline on code-made calls.** The code waits about 4 minutes for that result.

5. **Handle overruns.** If a job that code started can't finish in that window, reply in time with a final result that says the work is continuing, and let Claude get the output from a later tool call:

   ```json
   { "type": "tool_result", "tool_use_id": "toolu_07", "content": "Job 31 is still in progress. Get its output with a later call." }
   ```

   This block has no running status. If a different, async call has finished by then, its late result can travel in the same message.